**Q: Will our historical Chat and Cowork numbers get moved into the unified category once we enable the new unified Claude experience? And if we back out later, does everything get relabeled again?**

Past usage stays where it was filed in both cases. On Enterprise plans, data under Chat and Cowork unified, the reporting label for the new unified Claude experience that merges chat and Cowork, starts on the day a member first gets access. Whatever that member did earlier remains under Chat or Cowork. If you later turn the new unified Claude experience off, the usage recorded while it was on keeps its Chat and Cowork unified label, and new usage goes back to being reported under Chat and Cowork.